**Does this model take `speed: "fast"` or `inference_geo`?**

A self-hosted Claude Managed Agents server lets the operator answer both questions per model in `models.settings`, its map of catalog changes keyed by model ID. Acceptance of `inference_geo` is declared with `inference_geo_supported`. Acceptance of `speed: "fast"` is declared with `fast_supported`, which cannot be skipped for a newly added model. Skipping is allowed only when the added ID extends a known model's ID with a hyphen and further text.